**`pause_turn` on a message with a tool call: truncation or not?**

Not truncation. In a streaming TypeScript tool-runner loop for the Claude API (`client.beta.messages.toolRunner` with `stream: true`), `pause_turn` sits beside `tool_use` as a stop reason that is safe to continue from. The guard for cut-off tool input therefore excludes both:

```typescript
class TruncatedToolInput extends Error {} // defined in your code

const hasToolUse = message.content.some((b) => b.type === "tool_use");
if (hasToolUse && message.stop_reason !== "tool_use" && message.stop_reason !== "pause_turn") {
  throw new TruncatedToolInput(`tool input cut off by ${message.stop_reason}`);
}
```

Leaving out the `pause_turn` comparison would abort turns that should go on. Starting with `@anthropic-ai/sdk` 0.121.0, the runner resumes a paused turn on its own, so on those releases letting the loop proceed is enough.